**I already set up the Shopify connector so Claude can handle my product listings. That means Claude Duet can pay for things with Shop Pay too, right?**

No, those are two different things. The Shopify connector lets Claude work inside your Shopify store, for example to manage products and orders. Shop Pay is Shopify's wallet, and connecting it lets Claude Duet pay for purchases that you approve.

Each one is connected separately, and neither depends on the other. You can keep the Shopify connector without Shop Pay, or use Shop Pay with no Shopify connector at all. To have Claude Duet pay for purchases, connect Shop Pay inside Claude Duet, which is a research preview for Pro and Max plans in the US.